Cleanup should happen whether a hand-written browser agent finishes normally or an exception escapes its loop. For the beta browser toolset, Anthropic's TypeScript example creates the driver first, runs the conversation with Claude in `try`, and closes the driver in `finally`. Below, `MyBrowser` is the example driver, `backend` wraps your browser automation library, and `urlPolicy` checks `navigate` calls. A call made after `close` raises `ToolsetUsageError`. Python's SDK example uses a `with` statement instead: `with MyBrowser(backend, url_policy=url_policy) as browser:`.

```typescript
const browser = new MyBrowser(backend, { urlPolicy });
try {
  // manual loop
} finally {
  await browser.close();
}
```